Storing a document, using it in a Messages request, collecting a generated output and cleaning up afterward are four separate jobs in a Claude application, and the Files API handles all of them. Storage happens through an upload, which returns a unique `file_id`. Use happens by referencing that ID in Messages requests. Collection is a download, which is available for files made by skills or by the code execution tool but not for uploads. Review and cleanup rely on the list, retrieve and delete operations.